**Our app runs on several Claude models, and not all of them have mid-conversation tool changes. How do I disable a custom tool mid-chat when async tools are in use?**

Pick the method by model. Where mid-conversation tool changes (beta) are available, keep the tool's definition in place and send a `tool_removal` block that withdraws it. Calls already in flight can still receive their late results after the withdrawal. Where the model lacks the feature, answer each further call to that tool with a `failed` result whose content says the tool is no longer available. For a disabled rendering tool, the text might read "The render tool is no longer available." A Messages API app that spans both kinds of model needs both paths.